Anthropic's Office Hours Q&A with DoorDash pairs Boris Cherny, creator of the coding agent Claude Code, with DoorDash co-founder and CTO Andy Fang. Its introduction lists three topics that the two discussed: giving everyone tokens to experiment, landing projects in 3 to 5x less time, and why leaders have to play with the tools themselves.